Wider review, on top of working group consensus and Core Maintainer approval, is the highest bar for a spec change concerning skills in the Model Context Protocol (MCP), and it applies to breaking or fundamental changes. An additive change skips the wider review but still goes to the Core Maintainers after consensus. In-scope technical design needs consensus alone. These are the decision rights of the Skills Over MCP Working Group.